**Raised effort to `max`, still no reasoning text from Mythos 5.2**

*Adaptive thinking is on and I keep turning effort up, yet `block.thinking` in my TypeScript logs stays blank. Is the model skipping the reasoning?*

Blank text doesn't tell you that. What you're missing is the display setting. On Mythos 5/5.1/5.2, Fable 5/5.1/5.2, Opus 4.7 and later, and Sonnet 5 and later, the Claude API's thinking display defaults to omitted, which leaves the thinking text empty. Getting the text back is an opt-in, made inside the `thinking` object of your `client.messages.create` call:

```typescript
thinking: { type: "adaptive", display: "summarized" },
```

With `display: "summarized"` in place, the content blocks whose type is `"thinking"` carry text that you can read from `block.thinking`.